A research assistant at a geology lab runs a Python agent that searches field notes. She approved file reading and text search in advance, and local files open without interruption. Her approval function still fires whenever Claude reaches for notes stored on the lab's network share.

This is expected in the Claude Agent SDK. Her rule looks like this:

```python
allowed_tools=["Read", "Grep"]
```

It auto-approves `Read` and `Grep` calls with one carve-out: reads from network paths. No allow rule approves a file-reading tool's read from a network path, so rewording or widening the list won't change the behavior. Those reads can still arrive at `canUseTool`, the callback her application supplies for calls that still need approval, even though the tool itself is allowed. Pairing the list with `dontAsk` mode doesn't approve them either.